The Automation Anywhere Code plugin for Claude follows one structural rule, which its marketplace listing states this way: "Every solution is built inside a Process so it can grow." A Process, as the listing describes it, holds forms, approvals, decisions and AI agent steps, and it calls API Tasks and TaskBots for Windows/macOS.